The two-certificate limit can stop setup while you are replacing the certificate authority (CA) of a Claude Enterprise MCP tunnel. When that happens, the procedure must not be started over. Make room for another CA on the tunnel first. Then pick the work up at the step named **Run setup**, using the old CA fingerprint that you have in your records.